**Q: My MCP server asks users to pick from a fixed list of choices. Can I preselect one, and can it be any string I like?**

You can preselect one, but it has to come from the list. In Model Context Protocol elicitation (on-demand requests for information), a fixed choice is described by `EnumSchema`, which SEP-1034 (2025-07-22) defines in TypeScript as:

```typescript
export interface EnumSchema {
  type: "string";
  title?: string;
  description?: string;
  enum: string[];
  enumNames?: string[];
  default?: string; // NEW - must be one of enum values
}
```

Both `type` and the `enum` array are required, while `title`, `description` and `enumNames` are optional. The `default` that SEP-1034 added is also optional and must be one of the valid `enum` values. For authoritative requirements, consult the current MCP specification.